**Moments in the life of a Managed Agents session**

Several rules in the beta Sessions API on the Claude platform are tied to a particular moment. Apart from creation coming first, the moments below need not all occur, and they follow no fixed order.

**Creation.** A client sends `POST /v1/sessions`. Sessions can be listed with `GET /v1/sessions`, the same path with a different method.

**When an outcome is defined.** A `define_outcome` event defines an outcome, and its evaluation state is held in a `BetaManagedAgentsOutcomeEvaluationResource`, which covers a single outcome.

**When a session thread is created.** The agent for that `session_thread` is captured as a `BetaManagedAgentsSessionThreadAgent`, a resolved definition taken as a snapshot at thread creation time. It does not repeat the multiagent roster, which is read from `Session.agent`.

**Mid-session reconfiguration.** A `BetaManagedAgentsSessionAgentUpdate` can change `tools` and `mcp_servers` and nothing else. The array it provides fully replaces the old value, so a client that wants to keep existing entries must GET the session, modify the array and POST it back.

**When cost reaches the ceiling.** Under a `BetaManagedAgentsBudgetLimit`, a hard spend ceiling, the session issues no new model requests once its tracked list cost reaches `max_list_cost`.

**Archiving.** `POST /v1/sessions/{session_id}/archive` archives the session. Deletion is a separate operation with its own endpoint, `DELETE /v1/sessions/{session_id}`.